**Status checks that slow down as an MCP task ages**

A Model Context Protocol (MCP) server may notice that status checks on a long task grow sparse: 10 seconds apart after the first minute, then 30 seconds apart once 10 minutes have passed. Authors should allow for this in Claude Code cloud sessions and in claude.ai chats. A server that asked for a check every 2000 milliseconds can therefore see a slower pace on an older task, because in these environments the checks can be less frequent than the task's `pollIntervalMs` value asks.